# Worked example: an owner tidies up skills in Claude Enterprise

Priya, an owner of a Claude Enterprise organization, hears that the sales team uses two similar proposal-writing skills. One she provisioned to everyone months ago. The other a salesperson built and shared. She wants to understand the overlap and retire the old one.

**Tracing the shared skill.** Priya looks for `role_assignment` events, the form in which skill sharing appears in the audit log and the Compliance API. An event tells her who shared a skill or plugin, who received it, and the kind of share: peer-to-peer, group, or, for skills only, organization-wide. She finds that the salesperson shared the skill with three colleagues peer-to-peer. The log stops there, since it captures the share event and not what the skill contains.

**Checking its status.** In Organization settings > Plugins & skills, she opens the "Inventory" tab. For user-created or user-shared skills and plugins it shows metadata, sharing status, and scan status, but again not contents.

**Finding her own skill.** On the same tab she sets **Source** to "Your organization" and **Type** to "Skills." Searching by name would also work.

**Removing it.** She clicks the menu button at the end of the old skill's row and selects "Remove from library." The skill no longer appears in users' lists in Customize > Skills.

The salespeople couldn't have done this last step. Only owners add or remove organization-wide skills. An individual user can toggle a provisioned skill off for personal use but has no way to delete it.